Google Cloud KMS is where you create a customer-managed key for Enterprise Frontier Safeguards (EFS, beta) on Claude Models on Google Cloud (Anthropic managed). After creating it, register it with Anthropic under **Encryption keys** on the Claude Console's Data retention page, with **Organization** selected at the top. Make it a different key from the bucket's own key, which you create along with the bucket. The whole step is optional, since an EFS workspace without your key uses an Anthropic-managed key.